`"autoVerify": false` at the top level of `.claude/launch.json` disables auto-verify, Claude's automatic check of its edits, for one project in the Claude Desktop Code tab.

```json
{
  "version": "0.0.1",
  "autoVerify": false,
  "configurations": [
    { "name": "my-app", "runtimeExecutable": "npm", "runtimeArgs": ["run", "dev"], "port": 3000 }
  ]
}
```

Alternatively, turn off **Auto-verify changes** in the Browser pane's **⋯** menu, or under **More settings** in that menu if it isn't shown. Preview tools stay available, and you can ask Claude to verify at any time.